**What the preserved-thinking check binds a block to**

The preserved-thinking check, also called the history-editing check, ties a `thinking` block to the conversation that produced it. Three parts of a Claude API request count: the system prompt, the tool list and the earlier messages. If one of them changes afterwards, sending the block back can return a 400. The check covers Claude Fable 5.2, Claude Mythos 5.2, Claude Fable 5.1, Claude Mythos 5.1, Claude Opus 5.6, Claude Sonnet 5.6, Claude Opus 5.5 and Claude Sonnet 5.5. Whether the 400 is certain or only possible varies with the model, the platform and the `prefix_mismatch_behavior` setting.